**I don't want Claude checking with me on everything, only on one tool from an app I connected. Possible?**

Yes. Connectors link Claude to apps such as Gmail or Slack, and you can set an individual connector tool to "Always ask." Claude is built to ask you before each use of a tool with that setting. This is narrower than the permission setting in the message box, where Auto or Manual applies to the whole conversation. For actions with real consequences, like sending messages, you should still stay close and review what Claude does.